# Reference card: where `ant` answers come from

Questions about `ant`, the command-line client for the Claude API, fall into three groups, and each group has its own place to look.

**What exists, and how is it spelled?** The CLI describes itself in the terminal. With no subcommand, `--help` gives the local list of resources. After a subcommand, it gives the flags and parameters that the subcommand accepts.

```bash
ant --help
ant beta:sessions create --help
```

Beta resources, among them agents, sessions, deployments and environments, are addressed with the `beta:` prefix.

**What does the endpoint take and return?** The Claude API reference has an entry for every API resource that the CLI exposes. Use it for endpoint-specific parameters, for the fields of a request and for the schema of a response. It is useful when writing a nested body as a JSON or YAML document on stdin, because the CLI sends every field of that document, including nested fields that no flag matches.

**What did this run actually send?** Only a trace answers that. `--debug` is a global flag that every `ant` command accepts, whatever its resource:

```bash
ant --debug beta:sessions:events list --session-id session_01...
```

The trace appears on stderr. Its request headers let you verify values such as `Anthropic-Beta` and `Anthropic-Version`, and you can see the `Authorization` header with its API key redacted. Headers added through the `ANTHROPIC_CUSTOM_HEADERS` environment variable are checked the same way.